Building an AI strategy and putting Claude into use across an organization can call for outside expertise. Consulting partners and system integrators that belong to the Claude Partner Network provide that help, and Anthropic describes them as certified experts for implementing and scaling Claude. Organizations find them in the Claude Marketplace, under the heading "Scale with service partners."